**Wait it out or downgrade? What are my options when Claude fast mode hits its rate limit, and what does each cost me?**

You have two paths after a `429` on a `speed: "fast"` request.

**Wait for capacity.** Let the Anthropic SDK's automatic retries run (up to two by default). You accept a typically short pause and stay at fast speed.

**Fall back.** Catch the rate limit error and resend the request without `speed: "fast"`, so it runs at standard speed. On Claude in Microsoft Foundry, retry on a deployment of the standard model instead.

The fallback has a hidden price: a prompt cache miss. Requests at different speeds don't share cached prefixes, so a prefix cached by your fast requests can't be read by the standard-speed retry. Weigh that if your prompts depend on a long cached prefix.